**When should evals run in an AI-native development process? Once at rollout?**

Running them once at rollout is not what the playbook describes. In "The AI-native SDLC playbook", the Claude Academy course on bringing Claude into each stage of the software development lifecycle (SDLC), evals (evaluations) rerun whenever the agent's setup changes. The trigger is the change itself, so every modification to the setup brings another run. By the end of the course, you should be able to explain how these reruns work. The course is meant for organizations that already use Claude Code.